Missing chat history and missing uploaded skills were the two symptoms that some Windows users saw after Microsoft 365 updated in September and October 2026. The problem affected some users rather than everyone, and it appeared in the Claude add-in. Anthropic reported it as a warning for Claude for Outlook, its add-in for the Outlook inbox and calendar, and was working on a solution together with Microsoft.